**How to set up the /brief skill from the Legal plugin in Claude Cowork**

The Legal plugin for Claude Cowork includes a finished skill called `/brief`, modeled on how a working legal team uses it. The skill knows where past decisions are stored and how reviews are structured, and it reports what was concluded with a citation for every claim. Setup is done once. If Cowork doesn't appear for you, start a new conversation in Claude and follow the same steps.

1. Open the Legal plugin and add it.
2. Connect the tools that `/brief` draws on: your inbox, calendar, task tracker, chat, and wherever your reviews and decisions are stored. The skill reads across all of them.
3. In the chat bar, pick a place Claude can read, edit, and save to. This can be a working folder in the desktop app or a project. Every brief then lands somewhere you can find it later.
4. Ask Claude to tailor the skill to your team:

```
Customize the /brief skill from the Legal plugin for my team. Our reviews and past decisions live in [where our reviews are stored] — set up the daily memo and the topic brief around how my reviews are structured and the format I read fastest.
```

5. Let Claude walk you through your document store and templates. It rewrites the skill to match and shows the result as a file card.
6. Select **Save plugin** to add the tailored version to your account.
7. Test it. Run `/brief` on a question whose answer you already know, check the citations, and tell Claude to fix anything it got wrong.